By default, a masked environment variable in Claude Code's sandbox loses its whole value to a single sentinel, or stand-in. A structured value such as a connection string may need to stay parseable, with just the secret part hidden. A regular expression solves this: whatever its first capturing group catches in each match gets masked, and the remainder is untouched. The pattern needs at least one capturing group and can't share an entry with `decode`. In `sandbox.credentials.envVars`, the field for this pattern is `extract`.